**Troubleshooting: Claude Code isn't using my AGENTS.md**

**Symptom:** The repository has an `AGENTS.md` with instructions for coding agents, but Claude Code doesn't load it.

**Cause 1: a `CLAUDE.md` takes its place.** Under the default behavior, any `CLAUDE.md`, `.claude/CLAUDE.md`, or `CLAUDE.local.md` in the working directory makes Claude read those files instead. Look in parent directories too, because files above the working directory count.

**Cause 2: you added personal notes.** Creating a `CLAUDE.local.md` for uncommitted instructions turns off `AGENTS.md` for you. Type `/config` in a terminal session and set **Project instructions**, the setting that selects instruction files, to `claude-md-and-agents-md` to keep both.

**Cause 3: the name or location isn't supported.** Claude Code doesn't read `AGENTS.local.md`, `AGENTS.override.md`, or files under a `.agents/` directory. A matching `claudeMdExcludes` pattern also skips the file.

**Cause 4: support is unavailable in this session.** If **Project instructions** is missing from `/config`, Claude is reading `CLAUDE.md` files only. That happens when:

- the version is older than v2.1.277
- the built-in plugin that reads `AGENTS.md` was disabled through `/plugin`
- in some cases, this is the first session after upgrading from v2.1.276 or earlier, and `AGENTS.md` loads from the next session on

**Cause 5: the session type on an older release.** Before v2.1.281, some sessions, such as those on Amazon Bedrock or with telemetry disabled, read `CLAUDE.md` files only. Update Claude Code.

**Fallback for causes 4 and 5:** put a `CLAUDE.md` next to `AGENTS.md` that imports it.

```markdown
@AGENTS.md
```